Client-side compaction was an older option of the Claude SDK tool runner, the beta helper that automates the tool-calling loop. It is gone from the Python SDK as of 1.0.0. The TypeScript and Ruby SDK releases that send API version `2026-10-21` have dropped it too. The runner still supports compaction, for example server-side with the beta `compact-2026-01-12` and a `compact_20260112` edit in `context_management`.